A management consultant on a Pro plan has a habit of leaving his laptop propped open at the airport gate so that a long research task can finish before boarding. With Claude Cowork in the cloud, the workaround is unnecessary. Claude's work runs on Anthropic's servers instead of his computer, so it continues in the background after he closes the lid.

His sessions and files are saved to his Claude account, which makes the same sessions and files available on desktop, web, and mobile. He can start on the laptop and read the result on his phone after landing. On Pro, Max, and Ultra plans, new sessions run in the cloud on every surface. One limit applies: if the task needs files in folders he connected on the laptop, it can reach them only while the Claude Desktop app is open there.